# Five mistaken assumptions about repairing an EFS bucket setup

These corrections concern customer-owned storage on Amazon S3 for Enterprise Frontier Safeguards (EFS, in beta), set up with the Claude Console's **Connect storage** dialog. A storage destination is the bucket's entry in the Console.

**"Rerunning Terraform fixes any failed apply."** A rerun completes a first apply that failed partway. If another AWS account owns the bucket name, Terraform creates nothing. Delete the storage destination, connect one with another name, and apply with its commands. If your own account holds the bucket from an earlier apply, keep the name and restore the folder's state or run `terraform import`.

**"Editing the roles will make the test pass."** Not when **Test setup** reports "Anthropic could not assume the verify role" for a bucket that has never passed and has fixed role names such as `anthropic-efs-ingest`. That setup comes from an earlier setup file, and Anthropic rejects new buckets with fixed role names. Delete the destination and restart with a new bucket name and, for Terraform, a new folder.

**"Any copy of the setup file works."** A copy from elsewhere can create role names that the test can't find. Delete the destination, then connect a new one with a new bucket name and the dialog's file.

**"The account ID or region can be corrected later."** Both must match the deployment, and changing either means deleting the destination and connecting another.

**"Small command edits are harmless."** The exact command sets the external ID and role names. After a changed organization ID, rerun the dialog's command, and if Terraform stops, its message says what to add. With CloudFormation and a differing stack name, inspect the deployed stack's **Created time** and `BucketName` instead.